**A 3D printer help chat and a favor**

A maker of desktop 3D printers offers a Claude-powered chat for problems such as clogged nozzles and bed leveling. Its users are hobbyists, and some of them ask the chat to write a small script for renaming their model files. A support engineer thinks saying yes would be good service and wants to know whether it matters.

It matters for classification. On Claude Platform, an offering is promptable or non-promptable depending on what end customers can do with it. A support assistant is non-promptable if it answers only from the developer's help content and declines everything else. It is promptable if end customers can also have it write code or an essay. The renaming script is code, so allowing it makes the chat promptable. To remain non-promptable, the chat sticks to the printer maker's help content and declines the script request.